**What `{"type": "auto"}` means for tool calls**

`{"type": "auto"}` is the default `tool_choice` setting in the Claude API's Messages requests. It leaves the decision between calling a tool and replying directly to the model, such as Claude Opus 5.6, and the model makes that decision again on every turn. Two conditions lead to a call: the request matches the capability that a tool's description states, and the context doesn't already contain the answer. Stable knowledge, creative tasks, and conversational turns get a direct reply.

```python
tool_choice={"type": "auto"}
```